Whenever a new model comes out, Mei has to decide whether her product can adopt it. She is a reliability engineer, and she also keeps seeing generated code that contains errors. She wonders what a company running Claude for a very large audience built to handle both problems.

Lovable's answer was the subject of a Code with Claude session, "How Lovable vibecodes production software at scale", given by Fabian Hedin, the company's Cofounder and CTO. Among the systems Lovable built to run Claude reliably at consumer scale, the session covered a fleet-learning layer that catches coding mistakes. It also covered an eval loop, that is, a loop of evaluations, that gates every model release. The first system speaks to Mei's faulty code and the second to her adoption decision. A third topic was how to keep Lovable itself improving. Mei can watch the session's recording on claude.com for Hedin's walkthrough.